Ten test users was the testing limit, and no access request was needed to get started. A developer created an app in the Claude Console, tried it with as many as 10 test users, and then published it for review. The purpose was to let people use their Claude account to sign up for or sign in to that developer's app, website, or connector. This capability, called signing in with Claude, arrived in beta on December 16, 2026.